# Walkthrough: adding license headers to a repository with a Claude Managed Agent

Suppose a maintainer wants every source file in a GitHub repository to carry a license header, delivered as a single pull request. On Claude Managed Agents, Anthropic runs the agent loop, and each run (a session) gets a sandbox where the agent's tools execute.

**What the mount provides.** A `github_repository` resource puts the code on the sandbox's disk and nothing more. It has no way to create a pull request. That ability comes from the GitHub MCP server, so the agent declares that server as well.

**What the agent does, in order.**
1. It changes the files inside the mounted repository.
2. It pushes its branch from `bash`.
3. It calls `create_pull_request`, a tool on the GitHub MCP server.

**What the maintainer supplies.** The mount and the MCP server authenticate separately. The mount takes an `authorization_token`. The MCP server takes a credential that the maintainer stores in a vault through `vaults.credentials.create()`.

**What the network must allow.** If the sandbox's environment uses `limited` networking, the MCP server has to be reachable. Setting `allow_mcp_servers: true` does that. Naming the server's domain in `allowed_hosts` works equally well, provided that every declared MCP server's domain is listed.

**How the run begins.** A pull request is one deliverable, so the default kickoff applies: a `user.define_outcome` event with a rubric, which is a list of gradeable criteria such as "each source file starts with the header" and "a pull request is open". The harness keeps iterating and grading until the rubric passes. The maintainer does not send a `user.message` kickoff in addition, because a session takes one kickoff or the other.